Ten times weaker is how Anthropic rates the bare prompt "Write a summary" against a detailed alternative. The stronger wording is "Write a one-page summary for our VP of Product that leads with the recommendation and keeps the background to a single paragraph." It fixes a page limit, an audience and a structure that the three-word version leaves open. The comparison appears in the Claude Cowork Product Guide, in its tip about being specific about output.